`remoteFileDownloads` (beta) is a Claude Desktop setting for third-party (3P) deployments that controls which files users can download from an SSH host or from WSL in Code sessions. It was added in v5.11492.0 (2026-11-12). When it is unset, users can download documents, images and small text files. Read the setting's help before placing it in an MDM (device management) profile, because devices can lose settings or WSL sessions.